With her project finally compiling, a contractor building a tutoring app for Windows needs the first real lines of code: the ones that start the meeting library. In the example from the Zoom plugin's Windows Meeting SDK skill (Anthropic's knowledge-work-plugins repository), the Zoom Meeting SDK for Windows is initialized by filling an `InitParam` structure and passing it to `InitSDK`:

```cpp
#include <windows.h>
#include <cstdint>
#include <zoom_sdk.h>

using namespace ZOOM_SDK_NAMESPACE;

bool InitMeetingSDK() {
    InitParam initParam;
    initParam.strWebDomain = L"https://zoom.us";
    initParam.strSupportUrl = L"https://zoom.us";
    initParam.emLanguageID = LANGUAGE_English;
    initParam.enableLogByDefault = true;
    initParam.enableGenerateDump = true;

    SDKError err = InitSDK(initParam);
    if (err != SDKERR_SUCCESS) {
        std::wcout << L"InitSDK failed: " << err << std::endl;
        return false;
    }
    return true;
}
```

Both URL fields are set to `L"https://zoom.us"`, the language is English, and the log and dump flags are true. Initialization succeeded only when the returned `SDKError` is `SDKERR_SUCCESS`.